**"Write an impact report" (Claude Academy use case)**

"Write an impact report" is a Claude Academy use case that is listed as taking about 15 minutes in Claude. An impact report is a document that shows a nonprofit's board, donors and funders what its programs accomplished. In this workflow, Claude takes raw program data and participant outcomes and turns them into narratives supported by data visualizations, insights tailored to particular stakeholders, and authentic success stories. It combines data analysis with narrative development, so the finished report both proves impact and encourages continued support.